Research combined with the Google Workspace integration also has personal uses, two of which Anthropic suggested when it launched both for Claude on April 15, 2025. University students can create personalized study plans by having Claude analyze learning materials and notes from past courses while it searches for the latest academic research, interactive learning resources and expert explanations. Parents can have Claude scan emails and calendar events to highlight important commitments while it searches the web for updated school calendars, local community events and weather forecasts.